**New to service accounts here. I thought they belonged to the default workspace implicitly, but that membership doesn't show up when I list workspace members. Did I break something?**

Nothing is broken. In the Claude API, the List Service Account Workspace Members endpoint (`GET /v1/organizations/workspaces/{workspace_id}/service_accounts`) leaves the implicit default-workspace membership out of its list. A service account can therefore be missing from the response even though it has that implicit membership.

If you are building an inventory of memberships, don't treat this listing as covering the implicit default-workspace one. The endpoint has a second exclusion too: memberships of archived service accounts are omitted from the results.